Sofia maintains a web app whose dependency steps change every few weeks. Claude works on the code from her team's Slack channel, and she has been filing requests with an Owner to update the channel's shared startup script each time the install steps move.

In Claude Tag, setup for a single repository, such as installing its dependencies, goes in that repository's `CLAUDE.md` file and not in the environment, which is the organization-shared setup script, variables, and network access level that an Owner controls. Claude reads `CLAUDE.md` when it starts work in that repository. Keeping the steps there means the people who maintain the repository keep them current, so Sofia can edit the instructions alongside her code. The environment's setup script remains the place for tools that must be installed before Claude starts, such as a runtime or a database client.